An esports analytics firm has two tools headed for Microsoft Foundry. A quick match summarizer uses Claude Haiku 4.5, and a draft-strategy adviser uses Claude Opus 4.5. Each request in both tools names a token allowance for reasoning, and the developer asks whether the hosting option matters.

It matters for the adviser. The allowance is extended thinking (`budget_tokens` with `thinking.type: "enabled"`, on the Messages API), and Microsoft Foundry lists Claude Opus 4.5 as available for it only when hosted on Anthropic. Claude Opus 4.6 and Claude Sonnet 4.6 also appear only under that option, marked deprecated.

The summarizer can go either way, since Claude Haiku 4.5 is available under Azure hosting and under Anthropic hosting. Putting both tools under one option means choosing hosted on Anthropic. Extended thinking remains a legacy feature under both, and adaptive thinking is the recommended replacement.